**Does the Miller demo in Claude for Financial Advisors tell the clients when to claim Social Security?**

No. The Miller document is a fictional sample of what the plugin's `/pre-meeting` skill prepares before a client review, and it lists "Should we take Social Security at 62?" as a question the advisor should expect. One of the made-up clients, Jordan Miller, is 61 and turns 62 in March.

The prepared response recommends no claiming age. It says that "claiming age is worth modelling in the planning software, including how long either of you expects to keep working." That fits the division of work Anthropic describes for the plugin: Claude gathers, organizes, summarizes, compares and presents information, while the advisor exercises judgment, makes the recommendation and gives the advice.